**A marina's berth rules are scattered across three tools**

Berth assignments at a marina depend on written rules in a wiki, a draft-clearance script on the harbormaster's laptop, and a confirmation letter template. The developer wants `claude-sonnet-5-5` to have all three as one reusable unit and to reach for it whenever a boat owner asks about mooring.

An Agent Skill is that unit. Agent Skills are reusable, filesystem-based modules that extend Claude's functionality. Every Skill packages instructions and metadata, and resources such as scripts and templates are optional additions. For the marina, the wiki rules become the instructions, a name and description form the metadata, and the script and letter template are bundled as resources.

Once the Skill is available in its environment, `claude-sonnet-5-5`, one of the supported models, uses the Skill automatically when a request is relevant to it.